**Tried to update a domain entry on a Claude Tag Bundle and was told the API "stores no domain" for us. Who can explain that?**

Your Anthropic account team can tell you what your organization is able to change. If the code is `cmek_operation_unsupported` (status `400`), your organization uses customer-managed encryption keys. The Claude Tag API (beta, Claude Enterprise only) then refuses to add repositories or plugins, and to add or update credentials or domain entries.

The code has two messages, with braces marking the part that varies:

```text
{field}: entries cannot be added through this API for an organization that uses customer-managed encryption keys
```

```text
this API stores no {credential or domain} for an organization that uses customer-managed encryption keys
```

You received the second one with "domain" filled in.